Devi manages a small dog-grooming salon. Her second-choice applicant is good, but Devi is meeting someone else first and does not want to lose the runner-up to silence.

For this, the hiring-screener skill in Anthropic's Small Business plugin has a "hold" message, which goes to strong candidates who are not first in line. It says they are still under consideration, roughly where things stand, and a specific date by which they will hear. The skill calls that date "the whole value of the message." Its example reads, in part: "I'm talking to a couple of people this week and will know by Friday Aug 8."

The date is a promise. The skill says to put it on the calendar as part of sending the message and to actually follow up then, because a hold message with a broken promise is worse than no message.